**Troubleshooting: a Claude tool call is cut off or missing after a `max_tokens` stop**

*Symptom.* A Claude Messages API request that defines tools comes back with `stop_reason: "max_tokens"`, and the tool call you expected is unfinished or absent.

*Cause.* This stop reason means that output reached the `max_tokens` limit in your request, so the response is truncated. For plain text, a further request can continue it. A partial `tool_use` block, the content block that holds a tool call, needs a different remedy: repeat the request with more room so that the whole call is returned.

*Fix without strict tools.* Look at the final content block. When it is a `tool_use` block, send the same `messages` and `tools` again with a bigger limit. In the Python SDK:

```python
if response.stop_reason == "max_tokens":
    last_block = response.content[-1]
    if last_block.type == "tool_use":
        response = client.messages.create(
            model="claude-opus-5-6",
            max_tokens=4096,  # Increased limit
            messages=messages,
            tools=tools,
        )
```

*Fix with strict tools.* The last-block test is unreliable here, because the response can omit the interrupted call altogether. A response that shows no `tool_use` block at its end may therefore still have lost a tool call. Raise the limit and retry on every `max_tokens` stop:

```python
if response.stop_reason == "max_tokens":
    response = client.messages.create(
        model="claude-opus-5-6",
        max_tokens=4096,
        messages=messages,
        tools=tools,
    )
```

Both fixes apply to requests that don't enable Resumable Messages. That beta feature lets one turn span several requests and has its own steps for a `max_tokens` stop.